**Q: What if I ask `/legal-clinic:draft` for a document our clinic has no template for?**

The draft skill in Anthropic's legal-clinic plugin (claude-for-legal repository) tells Claude to say that the template is missing and to offer a cautious alternative. The scripted reply is:

> "The clinic's templates don't include [X]. I can attempt a draft from general principles, but flag this heavily — it hasn't been tuned for your practice area or jurisdiction. Better to ask [Professor] if there's an existing template."

So a draft from general principles is available, heavily flagged because nothing has adapted it to your practice area or jurisdiction. The route the skill recommends is asking the professor whether a template already exists.